**I assumed `/apollo:prospect` enriches every company its search turns up. Is that how the Apollo plugin does it?**

No, only the top 10. After the company search, the skill takes the domains of the top 10 results and passes them to `mcp__claude_ai_Apollo_MCP__apollo_organizations_bulk_enrich`. Enrichment here means filling in company details: the call reveals revenue, funding, headcount and firmographic data, which is descriptive information about the business itself. The skill uses that data to help rank the companies. Since the search itself runs with `per_page` set to 25, the enriched set can be smaller than the page of results it came from.